Technical writer Arjun is drafting the main instruction file for a form-filling workflow that his company's MCP server delivers to Claude. The instructions have to point to a template stored in a subfolder, and he has pasted in the long address that the developers use, `skill://pdf/templates/form.md`.

The workflow is a skill served with Skills over MCP, and its main file is `SKILL.md`. Inside `SKILL.md`, other files in the skill are named with plain relative paths, so Arjun writes:

```markdown
Fill in the fields listed in templates/form.md.
```

The full `skill://pdf/templates/form.md` address belongs in a different place: the `resources` array of the skill's `skills/list` entry, together with the file's `digest` and `size`. Arjun asks the developers to confirm that the template appears there, because Claude uses a loaded skill's file only if it was listed and its bytes match.